**Selection order for a connector's OAuth app**

The OAuth app behind sign-up from a connector, part of the signing in with Claude beta, is picked in the Claude Console by taking the first of two cases that applies. Case one: the product already supports signing in with Claude, so the developer opens that existing app, and a separate app for Linked billing doesn't change this. Case two covers everyone else, who creates a new app that is a confidential client.